**I run a small shop and keep hearing about a Claude plugin for businesses like mine. What does it actually do, and is it going to start paying people or emailing customers behind my back?**

The Small Business plugin puts Claude to work across the tools your business already uses: accounting, payments, CRM, design, contracts, email, files and calendar. You describe the job in plain English. Claude then reads the relevant data, does the work and shows you the result. That review comes before anything sends, posts or pays, so an email to a customer or a payment to a supplier doesn't go out until you have seen it. The plugin needs a Pro, Max, Ultra, Team or Enterprise plan.